`WebVideoSDK` is the name under which the Zoom Video SDK for Web exports itself when it is loaded from the CDN script rather than from npm. The script does not export `ZoomVideo`. Code that uses the CDN build therefore has to take the `default` property of `WebVideoSDK` and assign it, as the Zoom plugin's `video-sdk/web` skill for Claude shows:

```javascript
// CDN exports as WebVideoSDK, NOT ZoomVideo
const ZoomVideo = WebVideoSDK.default;
```